An advisor wants a full picture of a household's alternative holdings, covering accounts, figures, cash flows, terms and performance. Anthropic's Claude for Financial Advisors plugin calls this an alternatives brief, and `ask-caisey.md` gives the question for CAISey, CAIS's assistant. `{household}` is the subject and `{since}` is the start of the window:

```
For {household}, please list every alternative investment position. For each one, give the account it is held in, the fund name and share class, the manager and strategy, and whether it is a drawdown fund or an evergreen or interval fund; the commitment, called to date, unfunded commitment and NAV, each with its as-of date; the capital calls, contributions, distributions, subscriptions and redemptions since {since}, with their dates and amounts; any upcoming capital calls, with amount and due date; the lockup and redemption terms; and IRR, TVPI, DPI and RVPI, saying whether each is net or gross. Please name the household you are answering about, and if more than one household matches, list them instead of answering.
```

If fields go unstated, the follow-up names them in plain words as `{missing}`: "For the same positions, please give {missing}. Please name the household you are answering about."